# Resources and threads of a Managed Agents session in the Anthropic Rust SDK

In the Anthropic Rust SDK (anthropic-sdk-rust), Managed Agents sessions belong to the beta namespace and are reached through `client.beta().sessions()`. An accessor is a method that leads to a group of related calls, and two accessors below sessions are `resources()` and `threads()`. Each call takes one params value, and awaiting the call returns the type named here.

## Session resources

`client.beta().sessions().resources()` has five methods: `retrieve`, `update`, `list`, `delete` and `add`. There is no `create`. A resource is attached with `add(ResourceAddParams)`, which sends `POST /v1/sessions/{session_id}/resources` and returns `BetaManagedAgentsFileResource`. Listing is a GET on the same path: `list(ResourceListParams)` returns `Page<BetaManagedAgentsSessionResource>`.

The other three methods address `/v1/sessions/{session_id}/resources/{resource_id}`, and each has its own return type.

| Method | Verb | Returns |
| --- | --- | --- |
| `retrieve(ResourceRetrieveParams)` | GET | `BetaManagedAgentsGetSessionResource` |
| `update(ResourceUpdateParams)` | POST | `BetaManagedAgentsUpdateSessionResource` |
| `delete(ResourceDeleteParams)` | DELETE | `BetaManagedAgentsDeleteSessionResource` |

## Session threads

`client.beta().sessions().threads()` is smaller, with three methods and no create, update or delete. `retrieve(ThreadRetrieveParams)` calls `GET /v1/sessions/{session_id}/threads/{thread_id}`, and `archive(ThreadArchiveParams)` calls `POST /v1/sessions/{session_id}/threads/{thread_id}/archive`. Both return `BetaManagedAgentsSessionThread`. `list(ThreadListParams)` calls `GET /v1/sessions/{session_id}/threads` and returns `Page<BetaManagedAgentsSessionThread>`.

One level further down, `client.beta().sessions().threads().events()` reads the events of a single thread. Its `list(EventListParams)` calls `GET /v1/sessions/{session_id}/threads/{thread_id}/events` and returns `Page<BetaManagedAgentsSessionEvent>`, while `stream(EventStreamParams)` returns `EventStream<BetaManagedAgentsStreamSessionThreadEvents>`. This accessor has no `send` method.